A developer at a tutoring company is adding a settings screen to a homework helper and wants to know how many ways there are to control Claude's reasoning before it answers. She also wonders whether she can skip the setting entirely and get the same result everywhere.

The Claude beta Messages API handles this through the `thinking` configuration, whose type is `BetaThinkingConfigParam`. It has four variants: `BetaThinkingConfigEnabled`, `BetaThinkingConfigDisabled`, `BetaThinkingConfigBetweenTools` and `BetaThinkingConfigAdaptive`, that is, enabled, disabled, between-tools and adaptive.

She cannot assume that all four work on every model. The `type` values that are accepted depend on the model, and so does what happens when a request omits `thinking`. Before she offers a variant on the settings screen or leaves the parameter out, she should check Anthropic's thinking documentation, which describes each model's behavior.